Something has to sign the tokens that a Linked billing (beta) back end presents, whether that is Google Cloud, Kubernetes, AWS, or an unlisted provider that speaks OpenID Connect and gets registered as a federation issuer. If the signer hasn't been added yet, the Claude Console offers **Register a new issuer**, completed by filling in the details and pressing **Register**. The developer then picks that issuer in the **Identity provider** setting of the app's **Client authentication** tab.